Searching an old fitness-coaching app for the place where the Claude API version is chosen, a new hire finds nothing. The PHP code that generates workout summaries creates a client and sends messages, with no date string anywhere. The hire has been asked to move the app to a newer API version.

Every request to the Claude API uses an API version, and with the Anthropic PHP SDK that version follows from the SDK release. Requests use the API version that was current when the installed SDK's major version was released.

The task is therefore a dependency upgrade: moving to a new API version means upgrading `anthropic-ai/sdk` to a new major version. SDK version 1.0.0, for instance, is the first to use API version `2026-10-21`. Anthropic's guide "Migrating to API version 2026-10-21" explains how to upgrade.